**Q: My app has a dropdown for output style. I'd love for the pick to be remembered for the project, and ideally to kick in without a restart. Can the TypeScript Agent SDK do that?**

It can. Call `updateSettings()` on the `Query` object with the `"localSettings"` source and the `outputStyle` key, giving the style as a string. The value is merged into the project's local settings file, `.claude/settings.local.json`, so later sessions that load that source use it.

No restart is needed: the new output style takes effect on the running session's next request. `outputStyle` is the only key that `"localSettings"` accepts. The call rejects if you include another key, if the session runs over a remote transport, or if the session's `settingSources` exclude the source.